**I keep tweaking one argument on an MCP tool and squinting at the outputs to spot what changed. Can the Inspector diff two calls, or repeat an old one?**

It can do both, from the **History** panel under the form and result in the Tools tab of the MCP Inspector web client. Tick two runs and choose **Compare** to get a diff of their arguments and their results.

To repeat a call, use **Re-run** on a past run. It loads that run's arguments back into the form and sends them again, so it makes a real call rather than only filling the fields. Both features work on what History still holds: up to 20 runs per tool, cleared when you disconnect or switch servers.